**Q: I work on both a React frontend and a backend API. What would a Playground plugin code map show for each?**

The code-map template in Anthropic's Playground plugin has an example topic for each half. A code map is an interactive HTML page that draws components as nodes and their relationships as connections on an SVG canvas. For the frontend, the React component tree example shows components, hooks, context and state. For the backend, the API architecture example shows routes, middleware, controllers and models. These are two of the seven example topics that the template lists, and each names four kinds of element to put on the diagram.